**Looking up a single Claude Tag Bundle attachment**

Reading one attachment of a Claude Tag Bundle to a Slack channel or workspace, known as a Bundle Target, takes two identifiers: `bundle_id` and `target_id`. They have to match, because a `target_id` from a different Bundle's Bundle Target produces a 404. A Bundle Target that has been detached gives the same 404 status. In the Claude platform's beta organization API, this lookup is the Get Bundle Target endpoint:

```
GET /v1/organizations/claude_tag/bundles/{bundle_id}/targets/{target_id}
```